An administrator may want to be sure that Claude Desktop on third-party (3P) doesn't contact `downloads.claude.ai` for something the offline installer already carries, such as the Claude CLI binary or the VM workspace bundle. That behavior holds under two conditions: the app is Claude Desktop version 19.28495.1 or newer, and the `disableAutoUpdates` setting has the value `true`.